Shirin keeps a plugin and the plugin it relies on next to each other in a folder called `plugins-dev`. She wrote a shell alias that repeats the same Claude Code flag for each subfolder, and she has to edit it whenever she renames one.

Claude Code's `--plugin-dir` flag can take the parent folder directly. When a plugin and its dependency sit in one parent folder, she passes that folder once:

```bash
claude --plugin-dir ./plugins-dev
```

Two conditions apply. Claude Code loads the path as a folder of plugins if the folder isn't itself a plugin, and this behavior requires Claude Code v2.1.265 or later. The local copy of the dependency then satisfies her plugin's dependency entry, so she needs no marketplace install while developing.